A harbour's berth-scheduling agent was tuned months ago by someone who has since left. The current developer plans a one-line upgrade that sends only the new model's ID and assumes that everything else stays as it was.

In Claude Managed Agents (beta), that assumption fails. The agent's `model` field can hold `effort`, `speed` and `inference_geo` beside the ID, and an update to a new model replaces the whole value. Each setting missing from the update is reset. Retrieve the agent first, read its current settings, and resend the ones to keep:

```python
updated_agent = client.beta.agents.update(
    agent.id,
    version=agent.version,
    model={
        "id": "claude-opus-5-6",
        "effort": "medium",
        "inference_geo": "us",
    },
)
```

Here `agent` is the retrieved agent in the Python SDK, and the values should match your own choices. If the new model doesn't support a setting that you send, the API returns a 400 error and leaves the agent as it is.